**Timeline of a 21-Day Sequence in the outreach-composer Skill**

The outreach-composer skill, in Anthropic's Small Business plugin (GitHub repository anthropics/knowledge-work-plugins), illustrates its output template with a four-message sequence that runs over 21 days. The people and companies in it are made up.

**Before anything queues.** Claude is told to present the sequence for the owner's approval. Message 1 is shown whole, with subject and body. Messages 2–4 are summarized in a table with the columns #, Day, Subject and Angle, and the owner can ask for their full text.

**Immediately: message 1.** The opener is grounded in a specific trigger. In the example, it is a permit filed for the Kellogg Street building, and the subject is "Kellogg Street".

**Day +4: message 2.** Under the subject "Re: Kellogg Street", the follow-up brings a customer result.

**Day +11: message 3.** "Heads up on the code change" passes along a new commercial refrigerant rule with a January deadline. It is meant to be useful to the prospect either way.

**Day +21: message 4.** "Last one from me" is a clean close-out with the door left open.

**Without a mail connector.** In this case the skill works in draft-only mode, and the owner carries out the schedule by hand. Claude is instructed to deliver copy formatted for pasting into the owner's own email and to state this without apology. Every message carries a plain header with its send day, and Claude offers to track what went out if the owner tells it.